**Q: A teammate told me that a mid-generation consult with a stronger model only works on live requests. We want to move our overnight Claude research jobs to batch processing. Do we have to drop the advisor?**

Keep it. Batch processing supports the advisor tool (type `advisor_20260301`, beta), which lets the faster executor model consult a higher-intelligence advisor model during a task.

Cost tracking carries over too, because each batch item reports its own `usage.iterations` array. Entries with `type: "advisor_message"` are billed at the advisor model's rates, and entries with `type: "message"` are billed at the executor model's rates. The top-level `usage` fields cover executor tokens only, so read each item's `usage.iterations` to see what the advisor consumed.